**Q: What do we do with in-flight conversations during cutover to Claude Opus 5.6? Some need an edit that we can't express as an append.**

There are two options when an unavoidable edit, such as a changed tool definition, would fail the prefix check. That check confirms nothing before a returned thinking block has changed.

The first is to let those conversations finish on your current model, without the migration changes. The second is to have the API drop the failing blocks: on each remaining request, send the header `anthropic-beta: thinking-binding-controls-2026-08-01` and add `"block_binding": {"prefix_mismatch_behavior": "drop_block"}` to `thinking`. The request to Claude Opus 5.6 then succeeds, but without the reasoning in those blocks. Treat `"drop_block"` as a stopgap, because dropping blocks can raise output tokens.